A running tunnel stack, stored tokens and a certificate authority (CA) all persist on your cluster or host after a Claude Enterprise MCP tunnel is no longer wanted. None of them clears up without action. The procedure that ends this state is tunnel removal, which cannot be undone. Connectors are removed first, the stack is stopped second, archiving comes third, and credential deletion is fourth, with no step begun while an earlier one is unfinished.